Searching a Go codebase for a date string turns up nothing, which puzzles the new maintainer of a funeral home's obituary drafting tool. He knows that every Claude API request uses an API version, and he expected to find it written down in a settings file.

With the Anthropic Go SDK, the answer comes from the dependency. The SDK's major version determines the API version: requests use the API version that was current when that major version was released. The maintainer should check which major version the project imports.

The same rule tells him how to change it. Moving to a new API version means upgrading to a new major version of the SDK. As a concrete case, version 2.0.0 is the first to use API version `2026-10-21`, and its module path is `github.com/anthropics/anthropic-sdk-go/v2`.